**Q: What details do I get about the file when an artifact export goes to a partner app? Need format, size, version.**

All three are on the `claude_artifact_sent_to_partner` activity, which the Compliance API returns from `GET /v1/compliance/activities` when a member sends an export to a third-party application in Claude's connector directory.

- `claude_artifact_id` is the tagged ID of the artifact the file was exported from.
- `claude_artifact_version_id` is the version that was served to the member when they sent it.
- `mime_type` is the exported file's MIME type, such as `text/html`.
- `size_bytes` is a number giving the exported file's size in bytes.

The activity does not record the file's name or contents.